# Failure guide: which error the mcp-builder SDK v2 example produces

When a Model Context Protocol (MCP) tool handler throws, the error's message becomes the text of the tool result, and the model reads it. The MCP TypeScript SDK v2 example server in the mcp-builder skill (Anthropic's anthropics/skills repository) therefore sorts upstream failures into cases and words its messages around recovery.

**Did `fetch` itself throw?** The example tests `error instanceof DOMException && error.name === "TimeoutError"`.

- If the test is true, the request timed out. The example throws a new error: "The Example API did not respond within 30 seconds. Try again, or narrow the query."
- If the test is false, the original error is rethrown without changes.

**Did a response arrive with `response.ok` false?** The example runs `throw new ApiError(response.status)`, and the status decides the message:

| Status | Message |
|---|---|
| 401 | The Example API rejected the API key. Check that EXAMPLE_API_KEY is valid. |
| 403 | Permission denied: this API key cannot access that resource. |
| 404 | Not found. Check the ID; example_search_users returns valid user IDs. |
| 429 | Rate limit exceeded. Wait a minute before making more requests. |
| Any other | The Example API returned HTTP, followed by the status code. |

**Does code need to react to one particular status?** `ApiError` extends `Error` and keeps the number alongside the message:

```typescript
class ApiError extends Error {
  constructor(readonly status: number) {
    super(httpErrorMessage(status));
  }
}
```

The call to `super` takes its text from `httpErrorMessage`, the function holding the table above. Since `status` stays on the error object, a caller can separate a 404 from a permission problem, a rate limit or another failure.